Before any analysis appears, the triage memo for a received cease-and-desist letter carries two markings. First comes a work-product header whose form depends on the user's role as set in the plugin config; after it comes a privilege inheritance block. The file itself is saved as `<matter-folder>/cease-desist/inbound/<slug>/triage.md`, falling back to practice level if matter workspaces are off. These rules for location and opening belong to Step 6 of receive mode in the cease-desist skill of the ip-legal plugin, published in Anthropic's claude-for-legal repository.